When an agent behaves in a way that its code never specified, the cause may lie outside the code. Besides the values a developer passes at session start, a session also takes configuration from settings files and from environment variables. Model selection is one example, since any of these three inputs can choose the model. This is how configuration works in the Claude Agent SDK for both TypeScript and Python, where the values passed at start are called the `options` object.